After your Go code runs a tool that Claude requested, the output has to go back tied to the call that asked for it. The link is the `tool_use_id`, which you read from the call's `block.ID`. You don't need to assemble the `ContentBlockParamUnion` for the `tool_result` by hand, because the Anthropic Go SDK takes the ID, the content and an `isError` boolean in `anthropic.NewToolResultBlock`.

```go
// block is the tool call from resp.Content
result := "5"
resultBlock := anthropic.NewToolResultBlock(block.ID, result, false)
```